A program manager at a nonprofit keeps sticky notes reminding her when each security sign-off runs out. She would prefer to fill a calendar from real records.

The date she wants is in the Compliance API. Activities of type `org_security_control_attestation_updated`, listed by `GET /v1/compliance/activities`, describe changes to an attestation, which is an administrator's statement about a security control. Their `review_date` field gives the day on which the attestation was due to stop taking effect. It is an ISO 8601 date and refers to a UTC day, which she should keep in mind because her office is in another time zone.

Not every activity yields a calendar entry. `review_date` is absent when the attestation had no end date, and also when it was cleared, so her import skips those.